**Troubleshooting: surprising results after updating a vault credential**

These entries cover the Claude API's beta Update a Credential endpoint, which modifies a credential stored in a vault.

**The new OAuth access token has the old expiry.** On an MCP OAuth credential (`auth.type` of `"mcp_oauth"`), leaving out `expires_at` keeps the expiry already stored. A request that carried only `access_token` therefore left the previous expiry on the new token. Send the token's `expires_at` along with it, written as an RFC 3339 date-time that lies in the future.

**The token endpoint authentication type did not switch.** `token_endpoint_auth`, inside `auth.refresh`, holds the settings for authenticating at the OAuth token endpoint. Suppose a credential uses `client_secret_basic` and the update sends a new `client_secret` with the `type` `"client_secret_post"`. The credential keeps `client_secret_basic`, because it retains its current `token_endpoint_auth` type even when the other type accompanies the secret. Replacing the secret also requires that the credential already use one of those two types.

**Part of the networking scope disappeared.** On an environment variable credential (`auth.type` of `"environment_variable"`), the `networking` value in an update replaces the stored scope as a whole. Nothing is merged. Send the complete scope that the credential should have, including the parts meant to stay the same.

**The response doesn't show the secret that was just sent.** This is expected. The endpoint returns a `BetaManagedAgentsCredential` object describing the stored credential, and responses never include sensitive fields. A missing token or secret in the response is no sign that the update failed.